**Describing a file scope in the Claude API**

Two pieces of information describe a scope in the beta Files API of the Claude API: what kind of scope it is, and which resource does the scoping. The kind goes in a field named `type`, which takes the value `"session"`. The resource is identified by a string field named `id`, such as a session ID.

```text
type: "session"
id: string
```

The object made of these two fields is `BetaFileScope`.